### Fetching one resource by ID

*Surely every by-ID read on Claude Platform on AWS lands in the same CloudTrail category, since they're all plain GETs?*

The naming is consistent, but the category isn't. A `GET` on each of these ID routes maps to a singular `Get` action in the `aws-external-anthropic` IAM namespace, and the actions split into two groups.

Data events (data-plane operations):
- `GetModel` for `/v1/models/{id}`
- `GetUserProfile` for `/v1/user_profiles/{id}`
- `GetAgent` for `/v1/agents/{id}`
- `GetSession` for `/v1/sessions/{id}`

Management events (control-plane operations):
- `GetWorkspace` for `/v1/organizations/workspaces/{id}`
- `GetKey` for `/v1/organizations/external_keys/{id}`

Workspace and external key actions are organization-scoped control-plane operations, so CloudTrail classifies them as Management events even when they only read.